**Marking an entry point from the MCP Apps SDK**

A developer who builds a remote connector with the MCP Apps SDK and wants the app to appear on Claude's Artifacts page uses the same metadata as any other server. The tool must show up in `tools/list` with this `_meta`:

```json
"_meta": {
  "ui": { "resourceUri": "ui://example/home" },
  "openai/ui": { "entrypoints": [{ "type": "global" }] }
}
```

The `global` entry makes the tool a global entry point, and `ui.resourceUri` has to remain next to it. With the SDK, the way to set this is to hand that `_meta` object to `registerAppTool()`.